Consider a Claude Messages API prompt with fixed instructions and a fixed reference document, followed by a timestamp and the user's incoming message. The first two parts repeat on every request, while the last two differ each time. For prompt caching to reuse the repeated part, the `cache_control` marker belongs on the reference document, the final block that never changes. That marked position is the cache breakpoint, and it should stay off the timestamp and the message.